Suppose a list of Anthropic access events skipped one row. A developer at a kayak-rental marketplace asks whether her per-event checks would flag the gap, since she only ever checks what the list hands her.

They would not flag it on their own. Her checks are inclusion proofs from Claude Platform's transparency log, in beta for eligible Access Transparency customers. An inclusion proof shows that a specific event is present at its position under a signed checkpoint. It speaks for an event she was served, and does not by itself prove that the Activity Feed listed every leaf (committed event) the log holds.

The log's entry bundles contain every leaf, so she can read the complete set of committed events directly and compare it with her list. A brand-new entry may briefly appear in the log before the feed serves it, which is not a discrepancy.